A manager at a payroll-software company relies on confirmation dialogs to warn her about data loss. After a refused save on the Security posture page in claude.ai, she selects **Clear attestation**, and the confirmation says nothing about a comment.

That silence does not make clearing safe. The confirmation normally depends on the refusal message:

* If the organization cannot see the comment, the confirmation does not mention the comment, although clearing deletes it permanently.
* If a comment could not be loaded, the confirmation adds "Clearing also deletes any comment that couldn't be loaded." For an accepted risk on an automatic control or an information-only control, it says "reason."

One exception exists. An Accepted risk or Failed attestation on an automatic control, noted as not in effect because the control's check passes, gets a confirmation that does not depend on the message.